**Q: Every quarter I rebuild the same board slides from our variance workbook by hand. Can Claude do that part?**

Yes. Claude Cowork can take a finance variance workbook and build three board-ready executive slides from it: a headline page, a drivers page and an outlook page. It writes the result as a .pptx file. The headline page shows result vs plan, the drivers page shows the top movers and the known one-time items, and the outlook page covers what carries into the next quarter. Claude Academy lists this use case under the name "Variance to exec slides" and labels it a 10-minute Finance task for Claude Cowork.